**I'd like to try out a rewritten prompt against my production agent in Claude Managed Agents, just once, leaving the stored agent untouched. Possible?**

Yes. On CreateSession in the Managed Agents beta, pass `agent` as an object with `type: "agent_with_overrides"`. That form takes the agent's `id`, an optional `version`, and replacements for any of `model`, `system`, `tools`, `mcp_servers` or `skills`. The overrides are session-local, meaning that they apply to the session you are creating.

```json
{
  "agent": {
    "type": "agent_with_overrides",
    "id": "agent_abc123",
    "system": "You are a terse code reviewer. Report only defects."
  },
  "environment_id": "env_abc123"
}
```

Be careful if you override `model` as well: the agent's `effort` isn't carried over, and leaving out `inference_geo` clears the agent's pin for that session.